**Keeping a multi-turn tool exchange intact**

So that Claude can keep calling tools over several turns, a client should include the tool list with each request. Claude's earlier assistant blocks should be returned unaltered, and that covers thinking blocks along with their signatures. A limit on tool turns for each query bounds the exchange. Together these make up the conversation-history best practices for the Rust version of the Model Context Protocol (MCP) "Build an MCP client" tutorial.